Nadia manages a customer support group and has been told to "bring AI onto the team" by next quarter. Her first instinct is to spend a month drafting a rollout plan covering all forty staff. Claude Academy's course Building Effective Human-Agent Teams points the other way: start soon, but start small. Its getting-started checklist covers only a team's first two weeks. It begins with one collaboration space, three to five people and one agent. From there the team configures a multiplayer agent, shares its work openly, writes a roster and a north star (an ambitious, measurable goal), and gives the agent one visible job. The remaining items are rubrics for tasks, trust extended step by step, written instructions, and a weekly retro. Nadia can set the month-long plan aside and work through that checklist with a handful of colleagues.